# Inside a custom classifier run in Claude Approvals

Claude Approvals, in public beta for organizations on Team and Enterprise plans, decides who has to approve a pull request from rules in a policy file. A rule can depend on a classifier, which answers a question about the change. A custom classifier is defined in `.claude/classifiers/<name>/def.yml` and is named `repo/<name>` in a rule.

**Where it runs.** Each run of a `repo/` classifier is a Claude Code cloud session on Anthropic's infrastructure. An organization that requires self-hosted compute gets no answer from that run: the rule's condition reads `error` instead.

**What it sees.** From the pull request, the session can read the title, description, labels, author, commit messages, changed files, diff, approvals, and required reviewers. It can also read the classifier's own earlier runs, the policy files, and the files under `.claude/classifiers/`.

Two entries in the definition's `tools` list widen that view. With `findings`, the run reads parts of the review threads. With `code`, it gets read-only copies of files in two versions, at the pull request's head and on the default branch. Those copies are incomplete. Files left out include `CLAUDE.md`, `AGENTS.md`, `.claude/`, `.mcp.json`, and any file whose name ends in `.pdf`.

**What it changes.** The session itself can't write to GitHub, because its access is read-only. Some `tools` entries do write, such as `comment`, `labels`, and `reviewers`. For those, the run records what it asks for, and Approvals can carry out the request once the run is over.